**Reviewing a colleague's Go code for a Claude search agent. What sequence of calls should I expect to see if they used the tool runner properly?**

Look for three steps with the Go SDK's beta tool runner: define the tool and check the error, create the runner, then run it to the end.

```go
searchDocuments, err := toolrunner.NewBetaToolFromJSONSchema(
	"search_documents",
	"Search documents for relevant information.",
	handler,
)
if err != nil {
	log.Fatal(err)
}

runner := client.Beta.Messages.NewToolRunner(
	[]anthropic.BetaTool{searchDocuments},
	anthropic.BetaToolRunnerParams{
		BetaMessageNewParams: anthropic.BetaMessageNewParams{
			Model:     anthropic.ModelClaudeOpus5_6,
			MaxTokens: 1024,
			Messages: []anthropic.BetaMessageParam{
				anthropic.NewBetaUserMessage(anthropic.NewBetaTextBlock(
					"Search for information about the climate of San Francisco",
				)),
			},
		},
	},
)

finalMessage, err := runner.RunToCompletion(ctx)
```

Here `handler` is the function that does the search, and `client` comes from `anthropic.NewClient()`. Tools go in as a `[]anthropic.BetaTool` slice. `RunToCompletion` returns the final message along with an error that also needs checking.